**We upgraded our writing assistant to Claude Opus 4.8 and the voice feels different: blunter, fewer emoji. We didn't touch the prompts. What happened?**

You are seeing the model's baseline style. Prose style on long-form writing can shift with any new model, and Claude Opus 4.8 leans toward direct, opinionated writing. It uses minimal validation-forward phrasing (wording that leads by affirming the user) and is sparing with emoji.

If your product depends on a particular voice, re-evaluate your style prompts against this new baseline instead of assuming they still produce the same result. Compare Claude Opus 4.8's output with the voice you want, then adjust. For a warmer or more conversational product, that can mean adding an explicit request for a warm, collaborative tone.